**Fast mode for Claude Fable 5.2 on subscription plans**

Fast mode for Claude Fable 5.2 runs on usage credits when it is used on a subscription plan. A Team or Enterprise Owner also has to turn it on first. Anthropic stated both conditions in its November 9, 2026 announcement of the feature, which speeds up Fable 5.2's output by as much as 2.5 times using the same model with a faster setup.